Custom Connectors are Claude's way of connecting to remote MCP servers, which are Model Context Protocol servers hosted on the internet. Claude is only one of many MCP clients, the applications that support MCP, and many clients now support remote servers. The concepts behind Claude's Custom Connectors implementation apply broadly to other MCP-compatible clients too.